**Q: Quick check: to load Zoom's web Meeting SDK from the China CDN, the library path has to be set before preloading, correct?**

Correct. The `zoom-meeting-sdk-web` skill, in the partner-built Zoom plugin from the anthropics/knowledge-work-plugins repository, says the China CDN (content delivery network) location must be set before `preLoadWasm()` runs. You set it by calling `ZoomMtg.setZoomJSLib` with two arguments: the library URL `https://jssdk.zoomus.cn/{VERSION}/lib`, where `{VERSION}` is a placeholder, and the path `'/av'`. In code for the Zoom Meeting SDK for Web, the order looks like this:

```javascript
// Set before preLoadWasm()
ZoomMtg.setZoomJSLib('https://jssdk.zoomus.cn/{VERSION}/lib', '/av');
ZoomMtg.preLoadWasm();
```